A chat backend written in Go handles a turn of the conversation it calls `conv_42` and wants that ID on the OpenTelemetry tracing of this one Messages API call. The call keeps its first two arguments, the context `ctx` and the request `params`. Following them comes the Anthropic Go SDK request option that carries the ID, `option.WithOpenTelemetryConversationID`.

```go
message, err := client.Messages.New(
    ctx,
    params,
    option.WithOpenTelemetryConversationID("conv_42"),
)
```